**Writing tests for a tampered transcript. Expected result per setting on Claude Sonnet 5.5 and Claude Opus 5.5?**

Both models run the Claude API's prefix check, which verifies that the conversation before a replayed thinking block is unchanged. An edited history produced the same three outcomes on Claude Opus 5.5 (observed 2026-09-23) and Claude Sonnet 5.5 (observed 2026-09-29):

| `prefix_mismatch_behavior` | Outcome |
|---|---|
| `"error"` | 400 |
| `"drop_block"` | block dropped with reason `prefix_binding_mismatch` |
| unset | `thinking_mismatch_allowed` entry |

Plan around one exception. Claude Sonnet 5.5's `"between_tools"` thinking type rejects `block_binding` with a 400, so `drop_block` does not exist in that mode, and the second row cannot be tested there.